A graduate student in public health has three chores before a deadline: join several survey reports into one file, pull the numbers out of their tables, and produce a fresh summary document. She doesn't know whether one Python package does everything. Anthropic's `pdf` skill, in the anthropics/skills GitHub repository, answers by dividing the work among three libraries, each with its own job.

The first, pypdf, handles basic operations: merging, splitting, reading metadata and rotating pages. The second, pdfplumber, is for extracting text and tables. The third, reportlab, creates new PDFs. Following that division, the student joins the reports with pypdf, extracts the survey tables with pdfplumber, and builds her summary with reportlab. The imports in the skill's examples look like this:

```python
from pypdf import PdfReader, PdfWriter
import pdfplumber
from reportlab.pdfgen import canvas
```